**When does the `tear-sheet` skill in S&P Global's Claude plugin apply, and where does its data come from?**

The `tear-sheet` skill generates professional company tear sheets, and it takes its data from S&P Capital IQ by way of the Kensho LLM-ready API MCP server. As for when it applies, the skill's description says to use it whenever the user asks for a tear sheet, a company one-pager or a company profile. A request phrased with any of those three terms therefore falls within its stated scope. It is one of three skills in the S&P Global plugin, alongside `earnings-preview-single` and `funding-digest`.